Unused capacity isn't locked away when a Claude API organization caps one of its workspaces. Take a model with an organization limit of 2,000,000 input tokens per minute. While the capped workspace is idle, the others can draw on all 2,000,000. Their share falls to 1,000,000 when it consumes 1,000,000, and to 500,000 when it reaches its cap of 1,500,000. A workspace rate limit works this way: the others get the remainder plus anything left unused.